**Finishing an eval that stopped at 52 of 60**

With 20 cases run 3 times each, a `/claude-api hillclimb` round on a Claude-powered app should produce 60 result rows. If only 52 appear, the round does not need a fresh start or a modified command. Repeating the identical runner command carries on from where the earlier attempt ended, because resuming is idempotent at the level of a case and its repetition, written (case, rep). The count to recheck afterwards is the number of rows in `vN/results.jsonl`.